**Getting analytics and routing form responses from Zoom Scheduler**

To retrieve a response submitted to a routing form, a client of the Zoom Scheduler API sends GET to `/scheduler/routing/forms/{formId}/response/{responseId}`. The Zoom plugin's endpoint inventory puts this call under the Routing Forms tag and gives its operation ID as `Getroutingresponse`, written as one word with a capital G. Reporting analytics is a separate GET request to `/scheduler/analytics`, identified as `report_analytics`.